`timing.json` is the file in which the skill-creator skill, published in Anthropic's claude-plugins-official GitHub repository, records wall clock timing for a run. It is located at `<run-dir>/timing.json`. The file has nine fields: `total_tokens`, `duration_ms`, `total_duration_seconds`, and a start time, end time and duration for both the executor agent and the grader agent.

```json
{
  "total_tokens": 84852,
  "duration_ms": 23332,
  "total_duration_seconds": 23.3,
  "executor_start": "2026-01-15T10:30:00Z",
  "executor_end": "2026-01-15T10:32:45Z",
  "executor_duration_seconds": 165.0,
  "grader_start": "2026-01-15T10:32:46Z",
  "grader_end": "2026-01-15T10:33:12Z",
  "grader_duration_seconds": 26.0
}
```